`.is_relative_to(root)` is the Python check that confirms a path lies inside the project root in a handler for the Claude API's text editor tool (`text_editor_20250728`). It runs on the canonical path produced by `pathlib.Path.resolve()`, before the file is touched:

```python
from pathlib import Path

root = Path("project").resolve()
target = (root / path).resolve()
if not target.is_relative_to(root):
    raise ValueError("path escapes project root")
```

The handler rejects escapes through `..`, symlinks, absolute paths outside the root, and URL-encoded traversal such as `%2e%2e%2f`. The raw `path` is never passed to `open()`, `writeFile` or `unlink`.